`resumption_token_unusable` appears in the logs of a wedding-planning service, but only when a coordinator clicks "finish now" on an itinerary that stopped partway through the overnight bulk run. The button continues the work with an immediate live call.

The cause is the change of endpoint. Resumable Messages (beta header `resumption-2026-10-08`) lets a paused turn on the Claude API continue from a token, and the turn should be resumed on the endpoint where it paused. Moving it between a Message Batch and `/v1/messages`, in either direction, might fail with this error.

The service should record where each `claude-sonnet-5-6` turn paused. An itinerary that paused in a batch gets its token sent back in a new batch, as soon as results are available. One that paused on `/v1/messages` gets resumed on `/v1/messages`.